**Learning path in zoom-meeting-sdk-windows**

The zoom-meeting-sdk-windows skill, part of the partner-built Zoom plugin, lays out a learning path for the Zoom Meeting SDK for Windows in three skill levels, and each begins with the SDK Architecture Pattern document. Beginners then follow the Authentication Pattern to join a first meeting and consult Common Issues when problems arise. Intermediate developers learn Raw Video Capture for media processing and keep Interface Methods as a reference. Advanced developers building production bots master the Windows Message Loop and read the SDK headers directly.